A write-up of a cost-reduction project on a Claude app has several eval scores available: one from choosing the model, more from the prompt rounds, others from comparing effort levels. Those are selection scores, and together they make the overall gain look larger than it is. The write-up should quote the run that tested all three choices at once against criteria registered in advance. That run is the Step 5 joint confirm of the full (model, prompt, effort) configuration.